In a Python launcher for a veterinary clinic's appointment-summary agent, a developer has mixed up two IDs: she put the work item's ID where the session's ID belongs. She wants a clear mapping from the claimed object to the container's variables.

For Claude Managed Agents self-hosted sandboxes (beta, header `managed-agents-2026-04-01`), the Python SDK poller yields `BetaSelfHostedWork` items, and three variables come from each one:

```python
import os

from anthropic.types.beta.environments import BetaSelfHostedWork


def sandbox_env(work: BetaSelfHostedWork) -> dict:
    return os.environ | {
        "ANTHROPIC_WORK_ID": work.id,
        "ANTHROPIC_SESSION_ID": work.data.id,
        "ANTHROPIC_WORK_SECRET": work.secret or "",
    }
```

The result is the environment for the `docker` launcher process, not for the container. Only five names are forwarded with `-e`: those three, `ANTHROPIC_ENVIRONMENT_ID`, and `ANTHROPIC_BASE_URL`, which is forwarded only when set on the host. The environment key and the API key are never forwarded, since the worker inside authenticates with the per-session secret.